The Capabilities page of the Claude Console lets organization admins turn off web fetch for their organization. While web fetch is on, admins can set allowed or blocked domains for it on that page. Turning it off has a different effect on each product. A Messages API request that includes the web fetch tool fails with a 400 error. In a Claude Managed Agents session, `web_fetch` calls return an error result to the agent instead.